Order confirmations, delivery updates, appointment reminders, and one-off customer notices are all straightforward notifications or alerts. A user sending them may want delivery that is simple and reliable, with no logic to manage for each individual messaging channel. By the account of its own Claude Marketplace listing, this is the kind of work that Infobip Message was built for, using SMS, RCS, MMS, and Viber through Infobip.